Structurally, the Opus checkpoint block for the beta advisor tool has two parts. The first tells an Opus executor to call the advisor first on design, architecture, and risk questions, where its response would be analysis or a recommendation with no other tool calls. Simple factual lookups and arithmetic are excepted and answered directly. The second is the Hard rule, requiring an advisor call before the first write_file, edit_file, or state-changing bash call. Anthropic advises adding the block only after observing under-calling, never as a default.